**Seating plans that vanish with the session**

A wedding-planning app has an agent on a self-hosted Claude Managed Agents server write seating charts and place-card files. To keep things tidy, the app deletes each session as soon as it goes idle. Some couples then receive no files at all.

Two behaviors of the Files API, in preview on self-hosted servers, explain the loss. A session can go idle before the server has stored its outputs, and deleting a session deletes those outputs.

The app should delete last. It first waits for `session.files_synced`, the preview event sent when a turn's outputs have finished copying, which needs the `self-hosted-files-2026-12-09` beta. It then downloads the files. That wait needs a time limit, such as 5 minutes, and reaching the limit doesn't prove the work is over, since the server might still be copying. In that case the app confirms that it holds every file before deleting the session.